Different memory files in Claude Code face different size rules. A CLAUDE.md instruction file over 4 MiB is skipped. A smaller per-file limit governs CLAUDE.md files in subdirectories as well as path-scoped rules, which are instructions loaded only when Claude works with matching files. None of these files is subject to the cutoff of 200 lines or 25KB. That cutoff belongs solely to `MEMORY.md`, the index of the auto memory notes that Claude writes for itself.